Jonas handed out hardware keys for the main login and assumed the job was finished. The cloud roles, the secrets vault's admin panel, and the remote desktops still open with a password and an app code. His company is about to receive Specialized Access in Anthropic's Cyber Verification Program (CVP).

At the time of the customer's access to the CVP, phishing-resistant multi-factor authentication (a FIDO2/WebAuthn security key, a passkey, or a smartcard/PIV) must protect five things:

1. All accounts that can sign in to the Granted Workspace, the workspace under the grant, or hold credentials for it.
2. Approved Users' accounts at the customer's identity provider.
3. AWS, Google Cloud, or Azure identities that can call the model.
4. Administrative access to anything that issues or stores model credentials.
5. Any virtual desktop or enclave used to meet the requirements.